An event-ticketing startup wrote `while True` around its desktop agent's API calls. A colleague reviewing the code asks what happens if a seating-chart window never opens and Claude keeps requesting more actions.

An agent loop for Claude's computer use tool (`computer_toolset_20260801`) should have two exits. One is task completion, when Claude responds without requesting any tools. The other is a maximum iteration limit, which the sample Python loop sets through `max_iterations` with a default of 10:

```python
def sampling_loop(model, messages, max_iterations=10):
    for _ in range(max_iterations):
        response = client.messages.create(
            model=model, max_tokens=4096, messages=messages, tools=TOOLS
        )
        messages.append({"role": "assistant", "content": response.content})
        tool_results = process_tool_calls(response)
        if not tool_results:
            return messages
        messages.append({"role": "user", "content": tool_results})
    return messages
```

Here `TOOLS` declares the toolset and `process_tool_calls` runs the requested actions. The limit is a safeguard against infinite loops that could result in unexpected API costs. The startup can pass a different `max_iterations` value for longer jobs.